Priya maintains a release pipeline on GitHub Actions. Her jobs already receive signed identity tokens from GitHub, and she wants her Anthropic organization to recognize the system that signs them.

This is the job of workload identity federation (WIF), and the Claude API's beta Create Federation Issuer endpoint handles the registration. A call to `POST /v1/organizations/federation_issuers` registers an OIDC issuer, meaning the identity provider that signs the tokens, as one that Anthropic will trust for WIF in her organization. The call needs an OAuth access token with the `org:admin` scope, held here in `$OAUTH_TOKEN`:

```bash
curl https://api.anthropic.com/v1/organizations/federation_issuers \
    -H 'Content-Type: application/json' \
    -H 'anthropic-version: 2026-10-21' \
    -H "Authorization: Bearer $OAUTH_TOKEN" \
    -d '{
          "issuer_url": "https://token.actions.githubusercontent.com",
          "name": "github-actions"
        }'
```

A successful response returns the registered issuer, with an `id` such as `fdis_01SDCCSbTxrXDpWc1phhtcfK`.